With the sandbox enabled in the Python Agent SDK, the model can by default still ask to run a command outside it. It does so by setting `dangerouslyDisableSandbox` in tool input, after which the permissions system handles the request. The `SandboxSettings` key that permits these requests is `allowUnsandboxedCommands`, whose value is `True` when you leave it unset.

```python
sandbox_settings = {
    "enabled": True,
    "allowUnsandboxedCommands": True,  # the default
}
```